A teammate asks Sofia to paste her debug output into the team's shared bug ticket. She assumes it is safe, having seen that her Claude client hides header values in its logs. That assumption holds only in part. Redaction in Anthropic's Rust SDK, the `anthropic` crate (public beta), covers only the crate's own log targets: `anthropic`, `anthropic::http`, `anthropic::http::body` and `anthropic::credentials`. The logs of other crates in her program can show credentials, most of all at the `trace` level.

Wherever logs are shared, she should leave the other crates out. This filter turns everything off and then enables only the SDK's targets, at `debug`:

```text
off,anthropic=debug
```

She reruns the failing request with that filter and shares the new output instead.